**I'm an admin and want to promote a teammate to admin from my terminal. What credential can do that?**

Sign in with the `ant` CLI and use the access token you get. In a Claude Console organization, only some credentials can manage admins through the Admin API, meaning invite an admin, give a member the admin role, or change or remove an admin. A token from an `ant` CLI sign-in qualifies as long as the person who signed in is an admin, which you are.

Your network location can matter as well. When IP allowlisting is on for the organization, the token has to be used from an address on that list. Changing your teammate's role is this request:

```
POST /v1/organizations/users/{user_id}
```